An on-call engineer at a media company finds that traces stopped arriving because the API switched the export off. He reruns his infrastructure code and the export stays off.

The `anthropic_beta_telemetry_destination` resource of the Anthropic Terraform provider (public beta) manages an OpenTelemetry destination, the endpoint that receives exported spans. Its read-only `state` attribute says whether the destination receives deliveries, and Terraform does not change `state`. To enable the destination again after the API has disabled it, he uses the Console or the API.

One Terraform command also leaves him with an enabled destination:

```shell
terraform apply -replace
```

That route carries a risk. The replacement deletes the old destination first, so if the API refuses the new one, export stops.